Requesting an agent with the invalid ID `bogus` from Claude Managed Agents (beta) fails, and often the message is the only part of the error body worth showing. Anthropic's `ant` CLI can narrow the error output to that field, using the same kind of path that shapes successful output:

```sh
ant beta:agents retrieve --agent-id bogus --transform-error error.message -r
```

Success responses are shaped by `--transform`; its counterpart for errors is `--transform-error`.